A developer at a language-tutoring site lets new students log in with their Claude account. When a student arrives whom the site has never seen, she queries the users table for the same email address and trusts whichever row comes back.

Sign in with Claude, a beta service, calls for a second check in Step 5, where the back end creates or links the account. If the `sub` claim (the user's identifier for that OAuth app) in the ID token is new, search existing accounts by the token's `email` claim, ignoring case. This lookup needs the `email` scope. Treat the results as candidates only, and compare every returned address with the claim in application code.

The reason is that a database might match addresses that aren't actually the same. Trusting such a match could put the student inside someone else's account.